**Microsoft Foundry's two lists for background compaction**

Microsoft Foundry splits its support for background compaction, the Messages API beta that builds a summary alongside an ongoing conversation, by hosting. Hosted on Anthropic, Foundry has the same 17 models as Claude Models on Google Cloud (Google managed). Hosted on Azure, it has only these seven: Claude Opus 5.5, Claude Opus 5, Claude Opus 4.8, Claude Sonnet 5.6, Claude Sonnet 5.5, Claude Sonnet 5 and Claude Haiku 5.5.